# Decision guide: which Zoom Events API call handles attendees, co-editors, hosts and emails

The endpoints below come from the Zoom Events API reference in the partner-built Zoom plugin for Claude. Start from the task, then pick the path.

**Attendee actions need to be viewed or changed.** First decide the level.
- For the entire event, use `/zoom_events/events/{eventId}/attendee_action`. GET is `ListEventAttendeeActions` and PATCH is `UpdateEventAttendeeActions`.
- For a single session, use `/zoom_events/events/{eventId}/sessions/{sessionId}/attendee_action`. GET is `ListSessionAttendeeActions` and PATCH is `UpdateSessionAttendeeActions`.

**The co-editors of an event are changing.** Call PATCH `/zoom_events/events/{eventId}/coeditors` (`coeditoractions`) whether adding or removing someone. To see who the co-editors are, call GET on the same path (`getCoEditors`).

**The hosts of a hub are changing.** Unlike co-editors, hub hosts use separate methods for each direction. POST `/zoom_events/hubs/{hubId}/hosts` (`createHubHost`) creates a host, while DELETE `/zoom_events/hubs/{hubId}/hosts/{hostUserId}` (`deleteHubHost`) removes one. GET `/zoom_events/hubs/{hubId}/hosts` (`gethubhostList`) lists them.

**Hubs or their videos need to be listed.** GET `/zoom_events/hubs` (`getHubList`) returns the hubs, and GET `/zoom_events/hubs/{hubId}/videos` (`ListHubVideos`) returns one hub's videos.

**The question is about event emails.** Both operations under the Emails tag use GET. Choose `/zoom_events/events/{eventId}/email_types` (`listEmailTypes`) for the event's email types. Choose `/zoom_events/events/{eventId}/email_types/{emailTypeId}/send_status` (`listEmailSentStatuses`) for the sent status of event emails.